**`"ask"` in `toolPolicy` for the 31 unprompted write tools**

`"ask"` in the local Microsoft 365 connector's `toolPolicy` keeps Claude Desktop's approval prompt for a write tool. Set it on each of these 31 tools, but omit any blocked tool, since `"ask"` under an exact name overrides `"blocked"` for `"*"` or a wildcard.

- Mail: `outlook_batch_delete_messages`, `outlook_batch_modify_labels`, `outlook_create_draft`, `outlook_create_filter`, `outlook_create_label`, `outlook_create_reply_all_draft`, `outlook_create_reply_draft`, `outlook_delete_draft`, `outlook_delete_filter`, `outlook_delete_label`, `outlook_modify_labels`, `outlook_modify_thread_labels`, `outlook_trash_thread`, `outlook_untrash_thread`, `outlook_update_draft`, `outlook_update_label`
- Files and lists: `sharepoint_copy_item`, `sharepoint_create_folder`, `sharepoint_create_list_item`, `sharepoint_create_sharing_link`, `sharepoint_delete_item`, `sharepoint_delete_list_item`, `sharepoint_move_item`, `sharepoint_rename_item`, `sharepoint_update_file`, `sharepoint_update_list_item`, `sharepoint_upload_file`
- OneNote and Teams: `onenote_create_page`, `onenote_delete_page`, `onenote_update_page`, `teams_create_chat`